Crisis helplines, one kind of support that Claude points people to, are free services that help during tough times. They are staffed by trained personnel, who could be a volunteer, a counselor, or an individual who has been through similar situations. A helpline can usually be reached in more than one way, often by phone, text, and/or online chat. Most of them operate around the clock, every day of the year.